**Q: I'm writing a C++ app for Windows on the Zoom Meeting SDK and need captions. Does Anthropic publish any example I can follow?**

Yes, there is one inside the Zoom plugin, a partner-built Claude plugin in Anthropic's knowledge-work-plugins repository on GitHub. The plugin is meant for planning, building and debugging Zoom integrations, and it includes a Windows Meeting SDK example guide titled "Closed Captions and Live Transcription". Within the plugin the file is `skills/meeting-sdk/windows/examples/captions-transcription.md`, and the plugin itself sits under `partner-built/zoom-plugin/` in the repository. The guide's code is C++. It describes manual closed captions and live transcription, both reached through the SDK's `IClosedCaptionController` interface, then lists the required headers and begins the implementation with a caption event listener class.